**Reading Zoom Phone billing accounts**

To see the billing accounts in Zoom Phone, send a GET request to `/phone/billing_accounts`. To look at one of them in detail, append its ID to that path. The Zoom plugin for Claude, a partner-built plugin in Anthropic's knowledge-work-plugins repository, records these two reads in `skills/rest-api/references/phone.md` under the Billing Account tag, which contains no write operations. Their operation IDs are `listBillingAccount` for the list and `GetABillingAccount`, with a capital G, for the details.

```
GET https://api.zoom.us/v2/phone/billing_accounts
GET https://api.zoom.us/v2/phone/billing_accounts/{billingAccountId}
```